**Install** is the button that adds a skill from your organization's directory in Claude on Team and Enterprise plans. To reach it:

1. In Cowork, click "Customize" in the left sidebar ("Explore" if you have the new look).
2. Click the "+" button to open the directory.
3. Click the Skills tab.
4. Find the skill and click "Install."

Toggling an installed skill off removes it from your sidebar. The directory still lists it, so you can re-enable it later.